**I assumed Coinbase's work with Claude stopped at customer support. Did anything else come out of it?**

It went further than support. Anthropic's guide "Building Effective AI Agents" reported that the Claude-powered platform at Coinbase, the cryptocurrency exchange, had spawned 35-50 internal AI applications. Anthropic gave that figure as a range, and it described the effect as a change in how the company serves millions of users globally. The applications are mentioned alongside Coinbase's agentic customer support systems, whose Claude-powered agents handled thousands of messages per hour at 99.99% availability.